A travel planning chat uses Claude with web search to build itineraries. Long research sometimes takes several requests, and the app displays only the last reply. Travelers see the closing part of an itinerary with the earlier material absent.

This follows from how paused turns work on the Claude Messages API. When the server-side loop that runs server tools reaches its iteration limit, the response has `stop_reason` `pause_turn`, and the app continues by sending that content back. After one or more continuations, the last response holds only the final part of the turn. Showing the whole turn, or continuing the conversation afterward, requires keeping the paused responses too. In Python, without Resumable Messages (beta) and with no container, given existing `messages` and `tools`:

```python
turn = []
for _ in range(5):
    response = client.messages.create(
        model="claude-opus-5-6",
        max_tokens=4096,
        messages=messages,
        tools=tools,
    )
    turn.append(response)
    if response.stop_reason != "pause_turn":
        break
    messages.append({"role": "assistant", "content": response.content})
```

The `turn` list then holds every part in order.